In the Claude Console, **Workspace settings updated.** tells you that a customer-managed encryption key (CMEK), such as an AWS KMS key, was attached to the Claude Platform workspace you selected. It follows the **Confirm** click, and the attachment can't be undone. Activity on the key is visible in a different place: once the key takes effect, your cloud provider's audit log shows Anthropic's calls to it.